Running routine coding tasks, getting an explanation of a complicated piece of code, and managing git workflows can all be done by typing instructions in natural language. The Anthropic tool built for these jobs is Claude Code. Its README in the anthropics/claude-code repository calls it an "agentic coding tool" that lives in your terminal and understands your codebase, with the aim of helping developers code faster.